While proofreading a long stock report, a production assistant finds the same kind of figure written three different ways and cannot tell which years are history and which are forecasts.

The initiating-coverage skill in Anthropic's anthropics/financial-services repository (equity-research plugin) fixes these conventions for consistency in its Task 5 (Report Assembly) reference:

- Billions are written $X.XB, as in "$2.5B".
- Millions are written $XXXM, as in "$250M".
- YoY (year over year), QoQ (quarter over quarter) or CAGR (compound annual growth rate) is always specified.
- Small margin changes use basis points, as in "500bps".
- Years carry a letter: "2024A" is actual and "2025E" is an estimate.

Comparisons use "vs." and not "versus". The reference marks "Gross margin of 65% vs. 60% in prior year" as correct and "Gross margin of 65% versus 60%" as incorrect.